Four models that accept `role: "system"` entries in `messages` on the Claude API are not listed for that capability on Amazon Bedrock: Claude Sonnet 5.6, Claude Opus 5.6, Claude Mythos 5.2, and Claude Fable 5.2. A Bedrock deployment using the Messages API can instead choose Claude Haiku 5.5, Claude Sonnet 5.5, Claude Opus 4.8, Claude Opus 5, Claude Opus 5.5, Claude Mythos 5, Claude Mythos 5.1, Claude Fable 5, or Claude Fable 5.1. This coverage of mid-conversation system messages describes Amazon Bedrock only, not Amazon Bedrock (`bedrock-runtime`), whose availability is tracked separately.